**`content` limits on a system message event**

On a `system.message` event, the `content` field accepts 1–1,000 text items. C# and Go spell the field `Content`. The event appends system-level context to a Claude Managed Agents (beta) session and requires a model that supports mid-conversation system messages. This Python event has a single item, the smallest accepted number:

```python
{
    "type": "system.message",
    "content": [
        {"type": "text", "text": "The user's current timezone is America/New_York."},
    ],
}
```